Five different controllers in a bicycle-repair marketplace each carry a copy of the same instructions for Claude, and the copies have drifted apart. The PHP developer moving the feature to Claude Managed Agents asks where those instructions, and the model name, are supposed to live now.

They live on the agent. In Managed Agents, `model`, `system` (the system prompt) and `tools` are set on the agent object, which is created once and persists. A session, meaning one run, points at the agent and does not need to restate them.

```php
$agent = $client->beta->agents->create(
    name: 'Repair Advisor',
    model: 'claude-opus-5-6',
    system: 'You help riders describe bicycle faults.',
);
```

A `tools` array goes in this same call. Each controller then passes the stored agent ID to `$client->beta->sessions->create`. One exception exists: a session can override those three settings for itself alone, using the `agent_with_overrides` form of `agent`.